Five seconds is the tightest spacing you can request between memory store syncs on an SDK worker for self-hosted Claude Managed Agents (beta), and 15 seconds is what you get by default. The number is a minimum gap, so syncs can be further apart. To ask for 10 seconds, pass `10_000` to `memorySyncIntervalMs` in TypeScript, `10 * time.Second` to `MemorySyncInterval` in Go, or `10` to `memory_sync_interval` on the Python `EnvironmentWorker`:

```python
worker = EnvironmentWorker(
    client,
    environment_id=environment_id,
    environment_key=environment_key,
    workdir="/workspace",
    memory_sync_interval=10,  # seconds
)
```